A backend engineer at a tutoring company wants her Linux meeting program to fetch its sign-in token over the web with curl. She deploys to both Ubuntu and CentOS and needs the right packages on each.

The token is a JWT, the kind of value that a Zoom Meeting SDK app's configuration holds in its `token` field. The Meeting SDK Linux reference in the partner-built Zoom plugin (anthropics/knowledge-work-plugins) lists four Ubuntu 22/23 packages for curl-based JWT fetching:

```bash
apt-get install -y \
    libcurl4-openssl-dev \
    openssl \
    ca-certificates \
    pkg-config
```

For curl support on CentOS 8/9, the same reference installs two packages:

```bash
sudo yum install -y openssl-devel libcurl-devel
```

The package names differ between the two systems, so she keeps one command for each.